**We run our sign-in on Azure AD B2C. The Descope plugin for Claude has a dedicated skill for moving from that to Descope, doesn't it?**

It does. The skill is named `azure-ad-b2c-to-descope`, and it appears among the skills included in the Descope plugin in the Claude marketplace. It is intended for use whenever anyone asks about migrating from Azure AD B2C, short for Azure Active Directory B2C, to Descope. The description covers both a developer who is doing the migration personally and a technical lead who is still evaluating the move. A separate skill in the same plugin, `auth0-to-descope`, handles the equivalent questions for Auth0.